**Q: We're setting up a Slack channel for engineering questions. Which connection does Claude Tag need before it can look at our GitHub code?**

The channel needs the Code connection, which for this work means GitHub, and it is required. That connection is what lets Claude clone a repository, read the repositories an admin granted for the channel, and open draft pull requests. To see whether the channel has it, send `@Claude what can you access from this channel?`, and ask an admin to add the connection if it's missing. The repositories themselves also have to be granted to the channel, since Claude works only with the ones an admin granted there.